Access to raw video/audio data is one need that leads away from Zoom's prebuilt web interface, the Video SDK UI Toolkit. Building one's own rendering pipeline is another, as are a non-standard video experience and a requirement for complete control over a custom UI. In any of these cases, the `ui-toolkit/web` reference skill in the partner-built Zoom plugin for Claude advises using the raw Zoom Video SDK instead.